Skills from connectors is an option that a Claude Enterprise owner can turn on. In an organization with a customer-managed encryption key (CMEK), it creates two kinds of data under Anthropic's key. Anthropic caches each connector's skill list, holding each skill's frontmatter, such as name and description, and the paths, sizes and hashes of its files. Anthropic also saves a user's **Always allow** choice for loading a skill, with the connector's ID and the skill's name and version.